**The `debug-model` command in Claude for Financial Services**

Claude for Financial Services is Anthropic's GitHub repository anthropics/financial-services, a collection of reference agents, skills and data connectors for investment banking, equity research, private equity and wealth management. Its vertical plugins bundle skills, slash commands and data connectors by financial-services vertical. One of those plugins, financial-analysis, contains a slash command named `debug-model`, defined in `plugins/vertical-plugins/financial-analysis/commands/debug-model.md`.

The command's description is "Debug and audit a financial model for errors". The argument it expects is the path to an .xlsx model file.

The command file is short because it relies on a skill. Claude is instructed to load the `audit-xls` skill, to use the scope **model**, and then to audit the financial model that was specified.

Five kinds of fault are named as targets of that audit:

1. broken formulas
2. balance sheet imbalances
3. hardcoded overrides
4. circular references
5. logic errors

The instruction also says that the audit includes the full model-integrity checks, and it lists four of them in parentheses: BS balance (BS stands for balance sheet), cash tie-out, roll-forwards and model-type-specific bugs. The balance sheet therefore appears twice in the instruction, once as a fault to look for and once as an integrity check.

The repository's README states that nothing in it constitutes investment, legal, tax or accounting advice, that its agents draft analyst work product for review by a qualified professional, and that users are responsible for verifying outputs.